**`deleted_at` flags user deletion for classic projects only**

`deleted_at` signals a user's deletion of a project in the Claude Compliance API when the project is classic, meaning a claude.ai bundle of chats. Such a project stays in the list with the field set. A project in the new projects experience, one ongoing conversation that Claude coordinates, leaves no such entry: after a user deletes it, the API stops returning the project and its files, and its sessions are deleted with it. These endpoints serve Claude Enterprise organizations only.